Suppose a self-hosted worker finishes the tool calls for an agent's run, posts the results back and returns. The transcript does not go away at that point. It persists, and deleting it is what ends that persistence. The reason lies in the kind of object involved: in Claude Managed Agents, in beta on the Claude API and Claude Platform on AWS, sessions are stateful resources.